**Where do tool permissions get configured, and are they permanent?**

*New to Claude Managed Agents here. I can't figure out where I'm supposed to say which tool calls need approval. Also, if I choose badly, do I have to build a new agent?*

Permission policies, the settings that control which tool calls can run, live in the agent's `tools` configuration (`Tools` in the C# and Go SDKs). You supply them when you create the agent, for example in the `tools` argument of `client.beta.agents.create` in Python. They aren't permanent, and no new agent is needed: you can change them later by updating the agent. Such an update applies to sessions created afterward, while running sessions keep their existing toolset configuration. Managed Agents is in beta.